A data team lead installs a plugin that brings its own tool server. The company does not push that server itself, but the lead wants read tools approved in advance and delete tools removed.

Claude Desktop on 3P (third-party) handles this in `managedMcpServers`, the managed-configuration key for organization MCP servers. For a server that exists only in a plugin, the administrator adds an entry with `transport: "policy-only"`:

```json
{
  "name": "warehouse",
  "transport": "policy-only",
  "toolPolicy": {
    "read_*": "allow",
    "delete_*": "blocked"
  }
}
```

An entry's policy covers a plugin's server with the entry's URL or name, so `name` here matches the plugin's server. In `toolPolicy`, `allow` pre-approves a tool (except in Code, and Auto mode's safety check still applies), and `blocked` removes it. Renaming the entry later may stop the policy from applying to that server.